**Design note: progress indicators for a chat interface on the TypeScript Agent SDK**

*Goal.* A multi-step agent task mixes prose from Claude with tool calls. A chat interface should show progress through all of it, so we stream the text and display a status such as `[Using Read...]` for each tool. The Claude Agent SDK supplies the needed events once `includePartialMessages: true` is set; they arrive as messages whose `type` is `"stream_event"`.

*State.* A single boolean, `inTool`, records whether a tool call is under way.

*Rules.*

- A `content_block_start` event whose `content_block.type` is `"tool_use"` signals a new tool call. We print the status using `event.content_block.name` and set `inTool`.
- Text from `text_delta` deltas is written only while `inTool` is false.
- At `content_block_stop`, a set flag means we print "done" and clear it.
- The end of all the agent's work is a different message, `message.type === "result"`, tested next to the stream event branch.

```typescript
import { query } from "@anthropic-ai/claude-agent-sdk";

let inTool = false;

for await (const message of query({
  prompt: "Find all TODO comments in the codebase",
  options: {
    includePartialMessages: true,
    allowedTools: ["Read", "Bash", "Grep"]
  }
})) {
  if (message.type === "stream_event") {
    const event = message.event;
    if (event.type === "content_block_start") {
      if (event.content_block.type === "tool_use") {
        process.stdout.write(`\n[Using ${event.content_block.name}...]`);
        inTool = true;
      }
    } else if (event.type === "content_block_delta") {
      if (event.delta.type === "text_delta" && !inTool) {
        process.stdout.write(event.delta.text);
      }
    } else if (event.type === "content_block_stop" && inTool) {
      console.log(" done");
      inTool = false;
    }
  } else if (message.type === "result") {
    console.log("\n\n--- Complete ---");
  }
}
```

*Known gap.* A stream cut off during a tool call sends no `content_block_stop` for that block, so this loop would leave `inTool` set.